Consider a company that adopted Enterprise Frontier Safeguards (EFS) purely for its own use and now wants its customers covered on Claude Platform. That history, whether the own-use arrangement is current or past, calls for an extra check at the access step. Someone at Anthropic has to confirm that the company may offer EFS to customers: its account team, or, if it has none, the Anthropic sales team is the contact.